**I'm new to Anthropic's analytics endpoints. Do I have to give both a start and an end date, and how wide can the window be?**

The start is always mandatory and the end only sometimes. In the beta Usage and Cost Analytics API, every request needs `starting_at`. `ending_at` becomes required once you set `time_bucket_width`, the parameter that slices results into `1m`, `1h` or `1d` intervals.

A single request spans at most 31 days. With `1m` buckets the cap drops to 24 hours. Longer periods have to be split, so 60 days takes at least two requests, and two days at minute resolution also takes at least two. `starting_at` must additionally fall on or after 2026-01-01 and within the last 456 days.